A language school uses an earlier Claude Haiku model to draft lesson reminders. Its developer now wants Claude to read exam dates off testing centers' websites and hopes to stay in the Haiku family.

Reading live webpages calls for the browser toolset, one of the browser and computer use SDK toolsets in the Python and TypeScript SDKs. Claude Haiku 5.5 is the only Claude Haiku model that the toolsets support, and it is in beta through the Messages API on every platform that offers them, including Amazon Bedrock and Microsoft Foundry (hosted on Azure).

In this Python call for the Claude API, `client` is the SDK client and `browser` is the school's browser toolset instance:

```python
runner = client.beta.messages.tool_runner(
    model="claude-haiku-5-5",
    max_tokens=1024,
    tools=[browser],
    messages=[{"role": "user", "content": "Find the exam dates on example.com."}],
    stream=True,
)
for stream in runner:
    print(stream.get_final_message())
```